`client.beta.sessions.create` starts a Claude Managed Agents session in the TypeScript SDK. The example passes three fields: `agent`, which references an existing agent by ID and version; `environment_id`, the ID of an environment created earlier; and `async_tools`, set to `{ type: "enabled" }`. The session object that comes back exposes `id` and `status`.

```typescript
const session = await client.beta.sessions.create({
  agent: { type: "agent", id: agent.id, version: agent.version },
  environment_id: environment.id,
  async_tools: { type: "enabled" },
});
console.log(session.id, session.status);
```